On his first afternoon with Claude Code, a freelance web developer asks it to build an entire booking site in one request, and he is disappointed by what comes back. Anthropic's guide on scaling agentic coding calls this the "do everything" trap. According to the guide, agentic tools are enthusiastic but don't always have enough context to be impactful, and new users often give them massive, unbounded tasks with poor results. Its solution is test-driven development (TDD), in which tests are written before the code they check. TDD gives the agentic coding tool guardrails and clear success criteria. In practice, the developer would have Claude Code write tests first, implement enough code to pass one test at a time, and review each step before continuing.